**Settle events: what a capped session still accepts**

Settle events resolve work already in progress, and they are the only events a Claude Managed Agents (beta) session accepts while at or over its budget: `user.tool_confirmation`, `user.tool_result`, `user.custom_tool_result` and `user.interrupt`. An event that would start new work, for example `user.message`, returns status 400. The error message names the accepted settle events.